An app capturing raw Zoom video on Windows has three events to handle: a new frame arriving, the raw data status changing, and the renderer being about to be destroyed. The Zoom plugin's raw video capture guide gives each event a callback. Frames come in as a `YUVRawDataI420*`, and status changes as a `RawDataStatus`. All three methods are overridden in a class deriving from the Meeting SDK's `IZoomSDKRendererDelegate`.

```cpp
// Called when a new video frame arrives
void onRawDataFrameReceived(YUVRawDataI420* data) override;
// Called when raw data status changes
void onRawDataStatusChanged(RawDataStatus status) override;
// Called before renderer is destroyed
void onRendererBeDestroyed() override;
```